**Q: Checking my understanding of `srt proxy` in the Anthropic Sandbox Runtime: the host supplies the socket, and nothing gets forwarded unless another process says yes. Correct?**

A: Correct on both points. `srt proxy` is the mode of the Anthropic Sandbox Runtime (srt) that runs only its HTTP proxy, with no sandboxed child. It accepts connections on a listening socket that the host hands in, and it terminates every CONNECT in-process. A request is forwarded only when a separate process, called the decider, allows it. The proxy reaches that decider over another inherited descriptor, distinct from the listening socket. The protocol spoken with the decider is described in `docs/srt-proxy.md`.